AI Fluency for K-12 Educators, a Claude Academy course, gives four examples of what an educator can do when unsure whether an AI use is ethical: pause, consult a colleague, review district guidance, or pilot cautiously. They accompany the third commitment in the ethics exercise, which begins "When I'm unsure whether an AI use is ethical, I will:". The four are offered as examples, and each educator finishes the sentence in their own words.